**Get Workspace on Google Cloud (Anthropic managed)**

Get Workspace, the beta Claude API endpoint for retrieving one Workspace, is reached on Google Cloud (Anthropic managed) through the host `claude.googleapis.com`. The usual route follows a prefix that names the Google Cloud project, the `global` location and `claudeOrganization/invoke`. Authentication uses a gcloud application-default access token as the Bearer token:

```bash
curl https://claude.googleapis.com/v1/projects/$ANTHROPIC_GOOGLE_CLOUD_PROJECT/locations/global/claudeOrganization/invoke/v1/organizations/workspaces/$WORKSPACE_ID \
    -H 'anthropic-version: 2026-10-21' \
    -H "Authorization: Bearer $(gcloud auth application-default print-access-token)"
```